A real estate brokerage is pausing its listing-writer plugin for two weeks. The plugin has always followed its marketplace's default access, and the developer wants to know how to return to that arrangement afterward.

In the Claude Enterprise Plugins API, setting an organization-owned plugin's organization-wide installation setting to `not_available` gives an inheriting plugin a setting of its own. Removing that organization-wide setting later, with `DELETE /v1/organizations/plugins/{plugin_id}/installation_settings/{target}`, returns the plugin to the marketplace default. A full pause also requires each group setting to be removed or set to `not_available`, since group settings override the organization-wide value.

There is one gap to account for. Withholding a plugin through installation settings does not stop it from loading in a Claude Tag Bundle that already contains it.